An engineering firm has Mac laptops for designers and Windows machines for the accounting team. The administrator wrote a shell script that fetches the model credential, but Windows devices need a different script at a different path.

Claude Desktop on 3P (Claude Desktop in third-party mode) handles this with two managed-configuration keys. `inferenceCredentialHelper` holds the absolute path to the executable that prints the credential. `inferenceCredentialHelperWindows`, shown as "Helper script (Windows)" and available since version 2.2553.0, is a string with the full path to a script that Windows devices run instead, for example `C:\Tools\get-token.cmd`. When it is unset, the `inferenceCredentialHelper` script runs on every platform.

Both keys are consent required: from a bootstrap server they wait for user approval, unless machine-scoped device management set that server's address or `trustBootstrapDelivery` overrides it. In an MDM profile, the local configuration file or the Enterprise Admin Console, no approval is needed.